The `auto` policy, a permission setting in Claude Managed Agents (beta), makes its decision for each call rather than once per tool. Before a call runs, the server considers the tool, the call's input, the agent's earlier calls, and your intent, meaning what you asked for. It allows a call that it finds safe, denies one that it evaluates as high-risk, and pauses for your approval when it reaches no determination. No person reviews allowed calls, and their effects might not be reversible, so set `always_ask` on any tool that needs human review first.